Not every Claude model can be selected to clean up an agent's memory store from earlier transcripts. The choice is limited to Claude Haiku 5.5; Claude Sonnet 4.6, 5, 5.5 and 5.6; Claude Opus 4.7, 4.8, 5, 5.5 and 5.6; and Claude Fable 5, 5.1 and 5.2. These select models power dreams, which the Claude API offers in research preview through its Managed Agents API.